A PDF on disk has to be turned into a string before it can travel inline in a Claude API citations request. In Python, the file's bytes are read with `pathlib`, base64-encoded, and decoded into text. The finished string is assigned to the `data` field of the `document` block's `base64` source.

```python
import base64
import pathlib

raw_bytes = pathlib.Path("/path/to/document.pdf").read_bytes()
pdf_base64 = base64.standard_b64encode(raw_bytes).decode()

document_block = {
    "type": "document",
    "source": {
        "type": "base64",
        "media_type": "application/pdf",
        "data": pdf_base64,
    },
    "citations": {"enabled": True},
}
```